# Decision guide: run, or discard, the calls in a strict tool response

Setting `strict: true` on a tool definition in the Claude API makes Claude's tool inputs follow the tool's JSON Schema, and that guarantee applies when the stop reason is `tool_use`. Whether your code may execute a response's calls depends on how the response ended.

| How the response ended | Action |
|---|---|
| The stream closes with `message_stop` and the stop reason is `tool_use` | Run the calls |
| `stop_reason: "schema_enforcement_failed"` | Discard the response and run nothing from it |
| An early stop such as `max_tokens` | Run none of the streamed calls |
| An `error` event in the stream | Run none of the streamed calls |

**Why not run the blocks that did close?** After any stop other than `tool_use`, or after an `error` event, the final call might be incomplete. A block that looks finished isn't safe to execute either.

**What if a block never closed?** A streamed call can break off after part of it has reached you. That `tool_use` block has truncated input, never receives `content_block_stop`, and is the last block in the response. The stream then finishes in one of the last three ways in the table. Leave the open block out of your next request.

**What if nothing failed but a call is absent?** A strict call might miss its schema or name a client tool that the request doesn't include. On models later than Claude 5.5, the response can then contain fewer calls than you expected, and no error is raised. The `schema_enforcement_failed` stop is the rare outcome of such a mismatch, so don't depend on it as your only signal.